**The disk fills with folders left by helper agents**

Tomás maintains a firmware repository in Mercurial. He has Claude Code hand tasks to subagents set to `isolation: "worktree"`, each working in a copy that his `WorktreeCreate` hook clones. His cleanup script works when he quits an interactive session, yet dozens of clones from finished subagents remain, and the script's log never mentions them.

Nothing is broken. When a subagent or a workflow agent finishes, Claude Code keeps the worktree that the `WorktreeCreate` hook made for it and doesn't run the `WorktreeRemove` hook. Changing the cleanup script's logic won't help, because the event never fires on that route.

Tomás has to remove those worktrees himself once the work is done. He reviews each clone, keeps the changes he wants, and deletes the directory. The same applies to worktrees his hook creates for agents that a workflow runs.